The math-olympiad skill in Anthropic's anthropics/claude-plugins-official repository says the Agent tool cannot enforce tool restriction and subagents get the full tool set. It therefore requires a verbatim solver prompt that begins:

```
NO COMPUTATION. Do not use Bash, Python, WebSearch, Read, Write, or any tool that runs code or fetches data.
```

A StructuredOutput or similar return-mechanism call is allowed because it reports work rather than doing it. The skill warns that omitting these opening paragraphs produces subagents that grind Python for 30 iterations and confidently get wrong answers, since a pattern that fits n≤10 but fails at n=100 is not a proof.